A demo author on Anthropic's DevRel team needs two libraries and a small setup script for a new example in anthropics/claude-code-playground. Installing everything once at the top level of the repository, where other demos could share it, looks tidy to her.

The `CLAUDE.md` of this GitHub repository, which gives Claude its working rules there, rules that layout out. Entries, the individual setups, skills and demos that the repository shares, must be self-contained. Dependencies, lockfiles, scripts and instructions live inside the entry's own folder. The file also states the prohibition directly: "Do not add dependencies, package manifests or tooling at the repository root."

Her library declarations, lockfile, setup script and running instructions therefore all go into the folder for her demo, and nothing of that kind is added at the root.